# Troubleshooting: data that seems missing from hillclimb output files

In the hillclimb eval report tooling, an adapter produces `state.json` and a renderer produces `report.html`. Several apparent gaps in those files are intended behavior.

**"The adapter's warnings are not in `state.json`."** The fields `warnings` (`string[]`), `errors` (`string[]`) and `trace_stats` (`object[]`) are adapter diagnostics that live in memory after `load()` returns. Because they can contain absolute paths and filesystem error text, `build-report` strips all three before writing either output file. To see them, run `build-report.mjs` under `--check` and read stderr.

**"The data embedded in `report.html` shows `\u0001S:` and a key where transcript text should be."** That is a reference into `strtab`, a string table. A string of at least 1 KB that recurs across transcripts is kept once in the table, and its occurrences are replaced by `"\u0001S:<key>"`. The script `hc-adapt.js` resolves these references at load.

**"`state.json` has no `strtab`."** It never does. The table belongs to the `report.html` embed alone.

**"A tool payload is cut off in the report."** Payloads over 24 KB are clipped in the embed. The clipped payload comes with a pointer to the trace file, which is where to look next.

**"The report shows no splits or judge explanations."** The renderer hides anything absent from the state. Check whether the adapter emitted that data, since only `metrics`, `variants` and `examples` are needed for a report to render.